`time_bucket_width` sets the limits for a Usage and Cost Analytics API report that groups by project or project tag with no other dimension (anything besides `claude_project_id`, project tags, `cost_type` and `token_type`). These values apply to the beta under `analytics-usage-cost-2026-08-24`.

| `time_bucket_width` | Longest range | Project tags in `group_by[]` |
| --- | --- | --- |
| `1d` or not set | 31 days | Up to 5 |
| `1h` | 3 days | Up to 1 |
| `1m` | 6 hours | Up to 1 |